**Q: If I pass `ids = []` to `anthropic_workspaces`, that's the same as no filter and I get everything back, right?**

No. In the `anthropic_workspaces` data source of the Anthropic Terraform provider, an empty `ids` list matches nothing. The `ids` argument is a List of String that narrows the result to the Workspaces with those IDs, and it takes at most 100 of them. To skip this filter, leave the optional argument out.

Naming an ID does not guarantee that its Workspace comes back. The `include_archived` and `include_default` arguments, which control whether archived Workspaces and the organization's default Workspace appear, still apply on top of `ids`. IDs of Workspaces that the caller can't list are left out of the result.